A sales rep insists that he pushed a proposal from Claude into the team's presentation app, yet it never arrived there. Yuki in sales operations wants to see whether the send happened. The Claude Compliance API (`GET /v1/compliance/activities`) records it as `claude_artifact_sent_to_partner`. A partner is a third-party application listed in Claude's connector directory. When a member uses "Send to …" on an artifact, a file exported from it is made available over a temporary link for the chosen partner to fetch.

Each send produces one activity, in the artifact owner's organization, with the sending member as actor. Finding it confirms the rep's send but not the delivery: the activity is recorded whether or not the partner retrieved the file, and the partner's own import is not part of the record. The file's name and contents are not recorded.